**How to take an object from idea to parts with Claude 3D Builds**

Claude 3D Builds is a beta feature of Claude, announced by Anthropic on Dec 21, 2026, for designing 3D models of things a person wants to make. These steps follow Anthropic's description of it.

1. **Open the feature.** Ask Claude to use 3D Builds in a chat. Alternatively, go to the sidebar, open Your library or Artifacts, select +, and pick 3D Builds.

2. **Supply a starting point.** The "Design it" stage accepts four kinds of input: a description, a photo, a sketch, or a CAD (computer-aided design) file.

3. **Revise the model.** You can request changes from Claude, or you can adjust the model yourself.

4. **Check how it behaves.** In the "Try it" stage, watch the design in a simulation, or run a stress test for an early estimate of where a part might bend or break.

5. **Test real parts when it matters.** Anthropic cautions that the stress test result is an estimate. If the object holds weight or affects safety, test it in real life too.

6. **Collect the build materials.** The "Build it" stage gives you parts and step-by-step instructions. For projects made from materials other than 3D-printed parts, Claude can help as well, and that help includes printable templates.